A podcast show-notes generator displays "You're out of credit" whenever a request charged to a customer's account fails with HTTP 402. One studio complains that it bought credit last week.

The generator uses Linked billing (beta, in Claude Platform OAuth) to bill Claude API requests to each studio's Claude organization. The API can answer 402 when nothing on the billed organization's account is able to pay; the related error is `linked_organization_spend_limit_reached`. However, the response doesn't reveal whether missing credit or a spend limit triggered it, so the app's message claims more than it knows. A better message asks the studio to check its usable credit, the spend cap it set for the app, and its organization's monthly spend limit. Anthropic never shifts the refused charge to the developer automatically, though the developer can resend the request as one it pays for.